**Q: I'm deciding between copying my Dispatch data to a project and downloading it. I assume the download is the full backup and the copy leaves whole categories out?**

Both cover the same categories. When you save data from Dispatch, the retired Claude Cowork beta feature, "Copy to project" and "Download files" each keep three things: your Dispatch memory, your chat history, and a list of your scheduled tasks. The destination differs. Copying creates a private project called "Claude Dispatch" in your Claude account, while downloading saves a zip file to your Downloads folder. For very long chats, the size cap also differs: the newest messages are kept, up to 20 MiB when copying and 64 MiB when downloading. If your plan and organization allow both options, you can use both.